Stored transcripts are part of how Claude Managed Agents (beta) handles data: a session is stateful, and its transcript is kept until you remove it. The retention status listed for dynamic workflows, where an agent's program coordinates many other agents, sits alongside that behavior. Apart from self-hosted Managed Agents under Legacy ZDR, which is the only stated exception, the feature is not eligible for zero data retention, abbreviated ZDR.